An on-call engineer at a streaming service remembers fumbling through a runbook under pressure to undo a bad release. Now his team plans to let an agent respond to production trouble, and he asks what must be ready first. Anthropic's AI-native SDLC playbook says rollback should be the most rehearsed path in the pipeline: a single command that the agent can run, exercised regularly in staging.

The reason lies one stage later. In Stage 6: Maintenance, the "closing the loop" play has a deterministic script watch production and invoke Claude when a metric breaches its control band, a statistical range around a rolling baseline. That play calls the rollback, so the rollback has to be proven in advance. In one of the playbook's examples, the post-deploy 5xx rate breaches 3σ with a deployment in the window, and the agent triggers the existing rollback pipeline.